**Q: 403 from the Claude API when enabling a key. Which error codes go with that?**

Two codes specific to the Enable API Key endpoint come with HTTP status 403: `api_key_requester_unconfirmed` and `sandbox_egress_restricted`. The endpoint is `POST /v1/organizations/api_keys/{api_key_id}/enable` in the beta organization API, and it turns a disabled API key back on.

You can tell the two apart by reading `error.details.error_code` in the response body, since the status alone is identical. The endpoint's other two codes, `org_api_key_limit_exceeded` and `workspace_api_key_limit_exceeded`, use HTTP status 400 instead. It can also return the general HTTP errors that any Claude API method can return.